**What's the basic idea behind how Claude Tag handles access?**

Anthropic calls it agent identity and describes it as the foundation of Claude Tag's access model. Claude Tag places Claude in shared channels where many people work with it at once. Instead of borrowing one person's logins, Claude acts under its own accounts, which an admin sets up and ties to the workspace or channel. It posts in Slack as the Claude app, opens pull requests as the Claude GitHub App, and queries a data warehouse under an admin-provisioned service account. Admins define a baseline identity at the workspace level, every channel inherits it by default, and it can be overridden for a specific channel.